**`network_mode: "service:mcp-proxy"`**

`network_mode: "service:mcp-proxy"` puts the `cloudflared` container in the proxy's network namespace, so `localhost:8080` reaches the proxy. This excerpt comes from the programmatic-access compose file for MCP tunnels on Claude Platform (research preview):

```yaml
cloudflared:
  command: tunnel --no-autoupdate run --url http://localhost:8080
  environment:
    - TUNNEL_TOKEN
  network_mode: "service:mcp-proxy"

mcp-proxy:
  volumes:
    - ./config/mcp-proxy.yaml:/etc/mcp-gateway/config.yaml:ro
    - ./data:/data:ro
```

`cloudflared` takes the tunnel token from `TUNNEL_TOKEN`. The proxy gets its config file and the data folder as read-only mounts.